Kenji, a graduate student who writes simulation code for a physics lab, is curious about a tool that writes up a report on his AI coding sessions. His question is simple: does it send off all his conversations to produce that write-up, or something smaller?

According to its marketplace listing, the Receipts plugin for Claude Code sends something much smaller. The mining step, in which it reads session transcripts in ~/.claude/projects and runs read-only git commands, happens locally on his machine. Only a small aggregate summary is sent to write the report, and the listing says that this summary consists of counts and project names. Kenji should therefore expect the names of his projects to be part of what is sent, together with the counts, while the analysis of transcripts and git history stays local.